An importer of ceramics has closed its overseas branch. The systems accountant now has leftovers in the finance model: a category value for that branch, rules that mapped its accounts, a currency rate and a formula line that nobody uses. She wants to know which of these Claude has listed tools to remove.

Aleph, the Claude Marketplace plugin that connects Claude to live finance data, includes seven tools with names in this area. Two concern dimensions: `delete_dimension` and `delete_dimension_value`, with separate names for a dimension and a value within one. Two concern mappings: `delete_mapping` and `delete_mapping_rules`. The other three are `delete_calculated_item`, `delete_exchange_rate` and `delete_check`. Going by the names, her branch value, mapping rules, currency rate and formula line point to `delete_dimension_value`, `delete_mapping_rules`, `delete_exchange_rate` and `delete_calculated_item`.